**Q: What does the claude-for-manufacturing plugin do with a supplier price whose validity date has passed?**

The supplier-bid contract stores that date in `validity_until`, and its two consuming skills check it against different dates. The `supplier-quote-request` comparison checks it against today: if `validity_until` is earlier, the bid is flagged expired. It still appears in the comparison, but the skill does not recommend it until the supplier restates it. The `quote-build` skill checks it against the quote's date instead, and when `validity_until` falls before that date it flags the price as expired on the internal sheet. Example Finishing's bid in the contract's worked example has `validity_until: 2026-12-21`, so a comparison run after that date would mark it expired.